**When a Managed Agents session is waiting on your tool confirmation or result**

An agent in the Claude API's Managed Agents beta may be unable to continue until the client supplies something, for example a tool confirmation or a custom tool result. Suppose it is blocked on two events and the client answers one: another `session.status_idle` event follows, listing only the unanswered id. Once every blocking event is handled, the session runs again. (With `async_tools` enabled, it can go back to running before that.) This state is reported as the stop reason `requires_action`, and the pending ids are in `stop_reason.event_ids`.